**Q: Can Terraform tell me who created or changed an Anthropic federation issuer, and when?**

It can, through read-only attributes on each item of the `anthropic_federation_issuers` data source in the Anthropic Terraform provider. For timing, `created_at` records when the issuer was created and `updated_at` records when it was last updated.

Three more attributes identify who acted. The `created_by_actor_id` attribute names the actor that created the issuer, `updated_by_actor_id` names the one that last updated it, and `archived_by_actor_id` names the one that archived it. Each holds the actor's tagged ID, which is prefixed `user_` or `svac_`. All five attributes are strings.